The Task Role is the IAM role that holds the container's permissions in the AWS CDK stack of riv2025-long-horizon-coding-agent-demo, Anthropic's archived AWS re:Invent 2025 demo repository. The infrastructure README lists three groups of permissions for it:

- `logs:CreateLogStream` and `logs:PutLogEvents`
- `cloudwatch:PutMetricData`, scoped to the `ClaudeCodeAgent` namespace
- `elasticfilesystem:Client*`, scoped to the specific EFS file system

It sits beside a separate Execution Role, which pulls images and writes logs.